# Troubleshooting: folder paths or email addresses appear in Cowork telemetry

This entry covers the OpenTelemetry (OTel) events that Cowork exports on Team and Enterprise plans. Content capture is the feature that chooses which content, such as prompt text, those events carry beyond metadata.

**Symptom: events contain folder paths although content capture is off.**

This is expected. With neither content capture setting configured, current versions of Claude Desktop limit Cowork events to metadata, and `workspace.host_paths` counts as metadata. The attribute lists the paths of the folders a user connects to a task. Neither content capture setting has any control over it, so setting the `otlpContentCapture` key to `[]` leaves the paths in place. If folder names can be sensitive, the fix belongs in the telemetry backend: configure it to filter or redact `workspace.host_paths`.

**Symptom: events contain the user's email address.**

On first-party deployments, Cowork includes `user.email` in event attributes. The remedy is the same as for folder paths. If the address is a concern, have the telemetry backend filter or redact it.

**Symptom: a query on `user.email` returns nothing.**

Check the deployment type. Events from third-party deployments have no `user.email` attribute. Those deployments identify the signed-in user through a resource attribute named `enduser.id`, so query that attribute instead. The `endUserAttribution` setting controls `enduser.id`, which makes it the setting to check when user identity does not appear as expected.

**Symptom: `enduser.id` is missing on a first-party deployment.**

No fix is needed. Cowork exports `enduser.id` on third-party deployments only.